**Inspecting an MCP server interactively without a browser**

When there is no browser at hand, or a developer would rather not use one, a Model Context Protocol (MCP) server can still be tested interactively inside the terminal. Running `npx @modelcontextprotocol/inspector --tui node path/to/server/index.js` opens a terminal interface for the server that `node path/to/server/index.js` launches. This mode is the MCP Inspector's TUI client, one of three clients in the package alongside Web and CLI, and `--tui` is the flag that chooses it.